**`--session-id` when forking a Claude Code session**

`--session-id` sets a custom ID for a forked session in Claude Code. Version 2.0.73 (December 19, 2025) added this support. The flag was combined with `--fork-session` and with one of `--resume` or `--continue`:

```bash
claude --continue --fork-session --session-id <id>
```

Here `<id>` stands for the ID chosen for the fork.